Lucía writes Claude Code plugins and wonders what happens at startup when a plugin tries to record usage and nothing is there to receive it.

The agents-md mod, which loads `AGENTS.md` as project instructions, tests both cases in `tests/register.test.ts`. `$.telemetry` is the telemetry plugin's noun, the object on `$` through which analytics rows are sent. When a test seats a provider for that noun, the session start hands `$.telemetry` the mode row alone. That row is `agents_md_mode`, with the properties `mode` and `is_interactive`. When no provider is seated, the start goes on untouched.

This matches the mod's design: its `session.start` hook never awaits the row, and calls that find no noun are dropped without a trace. Lucía can run the tests with `claude plugin test mods/agents-md`.